**Q: I'm stumped. A user just authorized my Zoom app, I put their user ID in the path to list their meetings, and Zoom answers "Invalid access token". What am I missing?**

Look at the path. Apps that use Zoom User OAuth (the Authorization Code flow, where the app acts for an individual user) must write the keyword `me` in REST API paths instead of a `userId`. The authentication-flows guide in the partner-built Zoom plugin, part of Anthropic's knowledge-work-plugins repository, says that a path with a specific user ID returns exactly the "Invalid access token" message you saw:

```bash
# CORRECT for user OAuth
GET /v2/users/me/meetings

# WRONG for user OAuth — will return "Invalid access token"
GET /v2/users/abc123/meetings
```